A consent event that has no `organization_id` is left out of responses from the Compliance API Activity Feed, no matter when it was recorded. Only consent events tied to an organization come back from `GET /v1/compliance/activities`. Two activity types fall under this rule: `user_consent_revoked` and `user_consent_recorded`.